A sales rep who wants a single page explaining what changed at an account and where their offering fits can have Claude Cowork assemble it. The brief combines CRM history from a system such as Salesforce, public signals such as recent news and filings, and notes such as those from the last call. This Claude Cowork workflow for sales teams is called account research.